**A URL pattern marked deprecated in 2024 Zoom sample comments**

Comments in 2024 sample code mark one command payload for Zoom Virtual Agent as deprecated, as reported by the Zoom plugin's virtual-agent skill (partner-built, in the anthropics/knowledge-work-plugins repository). The skill places it under deprecated or legacy patterns and sets its preferred ways of launching URLs beside it. The deprecated item is the JSON payload of this command:

```
openURL
```